**Users of our Claude Sonnet 5.5 assistant mostly answer quickly but sometimes vanish for 15 minutes. Is there anything cheaper than the 1-hour cache?**

Keep-alive requests may be. These are small extra requests, sent during a pause, that refresh the 5-minute prompt cache; Anthropic sent them with `max_tokens` set to 1. In its September 24, 2026 triage runs on Claude Sonnet 5.5, with occasional pauses of 6 to 32 minutes, keep-alive cost 13% to 20% less than the 1-hour setting across three runs when 5% of turns were paused. With 10% paused, it cost 3% to 10% less.

The result reverses when pausing is the norm: with a pause of 6 minutes or more before every turn, the 1-hour setting was the cheaper one.